`JsonField`, like `JsonValue` and `JsonSchemaLocalValidation`, is found directly under `com.anthropic.core` in the Claude API Java SDK. `StreamResponse` shares the prefix but not the level: its full name has an additional `http` segment, `com.anthropic.core.http.StreamResponse`. A file that uses the JSON types and the stream type imports from both levels.

```java
import com.anthropic.core.JsonField;
import com.anthropic.core.JsonValue;
import com.anthropic.core.JsonSchemaLocalValidation;
import com.anthropic.core.http.StreamResponse;
```